**Q: Besides handing off jobs, what can Claude see or change in my Revnu account once the connector is added?**

The Revnu connector, listed in the Claude marketplace, lets Claude read the user's account with Revnu, an AI growth agent. Claude can browse leads, pipeline and results, and it can see what is waiting for the user's review. It can also act on existing workflows in three ways: listing them, pausing them or deleting them. The connector's tool list includes matching names such as `leads_list`, `results_get`, `review_list`, `workflow_pause` and `workflow_delete`. Approving items in the review queue remains the user's job.